**Provisioning flow creates workspaces with the key already set**

*Our onboarding runbook says to create each new Claude workspace with the CMEK key from the start. We're now limiting that AWS KMS key to named workspaces. Does the runbook still hold?*

It needs updating. Once the AWS KMS key for Anthropic CMEK (customer-managed encryption keys) is limited to specific workspaces, a new workspace should be created without the key. The reason is ordering: the workspace's compartment ID has to be in the key policy before the key is attached to that workspace.

Rewrite the runbook so that it creates the workspace with no key, copies its compartment ID (the Get Workspace endpoint returns it as `compartment_id`), adds that ID to the key policy's condition, and attaches the key last.